**Error 4709, 4711 or another 4700-4741 code: which guide to open**

Code 4711 from Zoom OAuth points to a scope mismatch, and the guide to read first is `troubleshooting/scope-issues.md`. For token errors anywhere from 4700 to 4741, such as expired, revoked or invalid tokens, the starting file is `troubleshooting/token-issues.md`. A 4709 means the redirect URI does not match, and `troubleshooting/redirect-uri-issues.md` is marked "START HERE!" for it. This routing, and the claim that 4709 is the most common OAuth error, come from the `zoom-oauth` skill in the partner-built Zoom plugin of Anthropic's knowledge-work-plugins repository.